With an Admin API key, Anthropic's beta Terraform provider can manage only part of an organization on the Claude API. Among the main organization types, the key covers `anthropic_workspace`, `anthropic_workspace_member` and `anthropic_external_key`. It leaves out `anthropic_service_account`, `anthropic_workspace_service_account`, `anthropic_federation_issuer`, `anthropic_federation_rule` and `anthropic_federation_rule_workspace`. A configuration that declares any of those five types should use a credential with the `org:admin` scope.